**Both are `running` blocks, so why can "so far" stay when I merge a progress update, while "still running" text in a first result is a problem?**

This comes up on the Claude API after you leave a Claude response out of `messages` and a new async result has to take the old block's place in the last `user` message.

A progress update is a late result, and the API tells Claude a late result's `status`. Replace it with one block holding both outputs and the new result's `status`; "so far" can stay.

In the block of a call's first running result, text saying that the work is still running can lead Claude to call `wait` and not report the outcome. The API accepts a final result combining both texts, but use the new result alone, keeping the job ID.